Setting a custom `ANTHROPIC_BASE_URL`, using `apiKeyHelper`, or using `ANTHROPIC_AUTH_TOKEN` leaves Claude Code without support for skills from MCP servers. The connection has to go directly to Anthropic with feature flag fetching enabled, except on a cloud provider, which has its own endpoint requirement. The model matters as well: it must be Claude Opus 4.8, Sonnet 5, Haiku 5.5, or later, or a Fable model. These are the model and connection requirements for MCP skills.